# On-Call Runbook: Conversation Check Alerts for the Claude Fable 5.2 Agent

**Trigger.** The agent logs a 400 error from the Claude API containing `is bound to a different conversation`. A thinking block failed the prefix check, which the API reference lists as the conversation check: content before the block no longer matches what was there when Claude produced it.

**Step 1: Set the search range.** If the conversation has a threshold compaction block (from compaction at a token threshold), messages before that block are out of scope. Inspect `system`, `tools`, and messages from the block onward. With async tools, also inspect any tool call still running at that block, along with its last result before the block.

**Step 2: Look for an edit.** All of these count:

- One reworded word in a tool description.
- An earlier message of any role that was changed, inserted, moved, or deleted.
- Altered text ahead of a thinking block inside the same message.

**Step 3: Unblock that conversation.** Send `"drop_block"` on its later requests. This beta setting affects only the request carrying it. In Python, with `system`, `tools`, and `messages` holding the conversation's stored values:

```python
client = anthropic.Anthropic()

response = client.beta.messages.create(
    model="claude-fable-5-2",
    max_tokens=16000,
    thinking={
        "type": "adaptive",
        "block_binding": {"prefix_mismatch_behavior": "drop_block"},
    },
    system=system,
    tools=tools,
    messages=messages,
    betas=["thinking-binding-controls-2026-08-01"],
)
```

The API discards the invalid blocks and the request succeeds.

**Do not** make `"drop_block"` the default for every conversation to quiet the alert. Dropping thinking has a cost, and a blanket setting hides the errors. File a ticket for the edit found in step 2.